**Only our setup token got out. I figured we'd still have to roll fresh connect tokens to every host on the Claude Enterprise MCP tunnel. True?**

Not as part of the standard leaked-token steps. Those steps deal with one kind of exposed token and run in a fixed sequence: revoke the token, check the certificates and tokens, then deploy new connect tokens. That third step applies only when the leaked credential was a connect token, so a setup token leak needs the first two. The check still matters for you, because a certificate authority added with a setup token stays active after the revoke. If a connect token could be exposed as well, these steps no longer cover the situation; check when to respond to a compromise.